`anthropic_beta_deployment` is the resource in the Anthropic Terraform provider that manages a deployment in Claude Managed Agents. A deployment is a configured instance of an agent. It binds the agent to everything needed to run it autonomously: an environment, credentials, initial events and an optional schedule. The provider is public beta software, and its only official source address is `anthropics/anthropic`.

```terraform
resource "anthropic_beta_deployment" "example_beta_deployment" {
  # agent, environment_id, initial_events and name are required
}
```